# How to Display a User's Video with the Zoom Video SDK Canvas API (Windows)

The Canvas API is the rendering path in which the Zoom Video SDK draws video straight into your window. The Zoom plugin in Anthropic's knowledge-work-plugins repository recommends it by default, unless you need frame-level access.

**1. Get the canvas.** Call `GetVideoCanvas()` on an `IZoomVideoSDKUser`. It returns an `IZoomVideoSDKCanvas*`.

**2. Pick an aspect ratio option.**

- `ZoomVideoSDKVideoAspect_Original`: letterbox or pillarbox, with no cropping
- `ZoomVideoSDKVideoAspect_FullFilled`: fills the window and may crop the edges
- `ZoomVideoSDKVideoAspect_PanAndScan`: a smart crop that fills the window
- `ZoomVideoSDKVideoAspect_LetterBox`: the full video with black bars

**3. Pick a resolution.** The fixed sizes are `ZoomVideoSDKResolution_90P` (160x90), `ZoomVideoSDKResolution_180P` (320x180), `ZoomVideoSDKResolution_360P` (640x360), `ZoomVideoSDKResolution_720P` (1280x720) and `ZoomVideoSDKResolution_1080P` (1920x1080). With `ZoomVideoSDKResolution_Auto` the SDK chooses, and this is the option that the plugin recommends.

**4. Subscribe and check the result.** Pass your window handle (`hwnd`) and both options to `subscribeWithView`. The call returns a `ZoomVideoSDKErrors` value, and `ZoomVideoSDKErrors_Success` means that the SDK is now rendering to the window.

**5. Stop rendering** by passing the same handle to `unSubscribeWithView`.

```cpp
IZoomVideoSDKCanvas* canvas = user->GetVideoCanvas();

ZoomVideoSDKErrors err = canvas->subscribeWithView(
    hwnd,                                    // Your window handle
    ZoomVideoSDKVideoAspect_PanAndScan,     // Aspect ratio handling
    ZoomVideoSDKResolution_Auto              // Let SDK choose
);

if (err == ZoomVideoSDKErrors_Success) {
    // Done! SDK is now rendering to your window
}

// To stop
canvas->unSubscribeWithView(hwnd);
```